For a streamed Claude Messages API response whose answer begins sooner, keep thinking text out of the stream by setting `display` to `"omitted"` in the `thinking` field. Both block kinds, reasoning and progress update, then arrive with no text. The setting is available without any beta header, and like every `display` value it leaves billing and Claude's generated content unchanged.